After shrinking a long Claude Code conversation down to a summary, a mobile developer notices that her unchanged CLAUDE.md was processed afresh and suspects a bug. This is how compaction works, whether she runs `/compact` or it happens automatically. Compaction replaces the message history with a summary, which invalidates the conversation layer of the prompt cache, because the shorter history shares no prefix with the old one. Project context (CLAUDE.md, auto memory and unscoped rules) is reloaded from disk and cached together with the conversation, so its cache is rebuilt even if the files are unchanged. The system prompt layer is still read from the cache when the conversation's prompt is current. If that prompt is out of date, such as after resuming the conversation, Claude Code switches to the current prompt and rebuilds that layer once.